**The success body returned for a verified Managed Agents grant**

The success response to a Claude Managed Agents workload authorization grant (beta) is a bearer token, returned by the token endpoint only if every check on the grant JWT passes. Restrict the token's audience to the value of the request's `resource` parameter, which identifies the MCP server. Always include `expires_in` so that Anthropic can renew the token before it expires.

```json
{
  "access_token": "eyJhbGciOiJSUzI1NiIs...",
  "token_type": "Bearer",
  "expires_in": 300,
  "scope": "tickets:read"
}
```